**Keeping Claude to part of a tool's content**

Suppose a team wants Claude, working in Slack through Claude Tag, to read three folders out of a large drive or one project out of many. Looking for a folder or project picker on the connector won't help, because none exists. The permissions of the account behind the credential decide Claude's reach inside the tool. The fix is to narrow that account in the tool's own settings, and the Claude Tag connector, which simply holds Claude's credential for the tool, inherits the narrower reach.